**Q: A SCIM deletion got flagged as retained by another directory. How do I find out which directory is still holding on to the user?**

Look at `retained_by_idp_connection_ids` on the same `scim_user_deleted` activity in the Compliance API feed (`GET /v1/compliance/activities`). This array holds the IDs of the identity provider connections whose SCIM directories still list the user, in a form like "idpc_01Ab...".

An excerpt of such an activity:

```json
{
  "type": "scim_user_deleted",
  "retained_by_another_directory": true,
  "retained_by_idp_connection_ids": ["idpc_01Ab..."]
}
```

The array is tied to the boolean `retained_by_another_directory`, which is `true` when the deletion removed none of the user's organization memberships because another directory lists them. Unless that boolean is `true`, the array is empty or absent.